Whom does the agent act for? In Claude Managed Agents, that question decides how an agent should authenticate to an MCP server. An agent that reads one user's email works on that user's behalf, so the user's token belongs in a vault, where sessions get their credentials. An agent that sorts every incoming support ticket represents no single user and should appear as itself. For that second kind, use workload authorization grants (WAG), a Claude API beta available by request.